Finding out whether a grader has finished with an outcome in Claude Managed Agents (beta) can be done in two ways. A client on the session event stream waits for `span.outcome_evaluation_end`. A client that prefers polling calls `GET /v1/sessions/{session_id}`, and treats `evaluating`, `running` and `pending` as signs that evaluation is incomplete. Those values appear in `outcome_evaluations[].result`, reached in the Python SDK like this:

```python
session = client.beta.sessions.retrieve(session.id)
results = [o.result for o in session.outcome_evaluations]
```